A platform lead at a logistics company is tired of arguing over which problems justify waking someone at night. She opens `templates/ONCALL.md`, the policy template in Anthropic's On-Call Kit (GitHub repository anthropics/oncall-kit), a reference kit that puts Claude in a team's incident channel. It gives her three severity norms:

```
- **Page** (any hour): {{definition}}
- **Business-hours ping**: {{definition}}
- **Morning log line**: everything else
```

Her team writes the first two definitions itself, because a human sets every policy value in this file. Whatever meets neither definition falls to the morning log. Just below, the Deploy windows slot asks her to name how to check whether a deploy is in progress: the `deploys` capability binding, a channel or a calendar. That answer matters because paging criteria may exempt a known deploy window.